**The `com.anthropic.claudefordesktop` payload on macOS**

The `com.anthropic.claudefordesktop` payload of a macOS configuration profile is where you add the key that pins a proxy for Claude Desktop on 3P. For a fixed proxy address, the entry looks like this:

```xml
<key>egressProxyUrl</key>
<string>http://proxy.example.com:8080</string>
```

Deploy the profile with MDM, then quit and reopen Claude Desktop, since the key is read once at launch. Version 1.44121.1 or later is required.